**I've got an old Claude Code conversation that's already over 400K tokens. If I resume it, which compaction limit applies?**

The limit is 1M at first. On a current native 1M model (the Fable models, Sonnet 5 and later, Haiku 5.5, or Opus 4.7 and later), the default auto-compact window is normally 400K. That window is how full the context can get before Claude Code compacts the conversation. When you start a session by resuming a conversation that's already past 400K tokens, the default window is 1M until the conversation compacts. This applies, for example, when you start with:

```text
claude --resume
```

To see the window in the resumed conversation, wait for a reply from Claude and then run `/autocompact` with no value. To compact sooner, set a smaller window.